**Worked example: a Claude Max account, an MCP server and one rating**

Priya has a Claude Max subscription and has chosen to let Anthropic use her chats and coding sessions to improve Claude. Max is one of Anthropic's consumer plans, along with Free and Pro, and the consumer training policy extends to Claude Code when it is used from such an account. Commercial products such as Claude for Work and the Anthropic API fall under a different Privacy Center article, so her case would need a separate reading if she used those.

*Morning.* Priya runs a Claude Code session with a local MCP server attached. Anthropic may use the entire related session to improve its models, along with any content, custom styles or conversation preferences. The raw content from the MCP server is excluded, as it would be for a remote MCP server or a connector such as Google Drive. Partway through, she copies some of the server's data directly into the conversation, and that copied data may be included.

*Noon.* She uses Claude for Chrome. Data collected during that use is also among the data that Anthropic may use for model improvement.

*Afternoon.* In a chat with Google Drive connected, Priya presses the thumbs down button, which sends feedback to Anthropic. The whole related conversation, with its content, custom styles and conversation preferences, is then stored in Anthropic's secured back-end for as long as 5 years. The feedback data leaves out raw Google Drive content, and it would likewise leave out raw content from remote and local MCP servers. Anything that she copied directly from Drive into the chat may still be part of it.